Every new support ticket at a bike-rental company triggers code that creates an agent instance with detailed instructions in its system prompt. The call succeeds, yet no ticket ever gets a reply, and the developer has begun adding retries.

Retries won't help. In Claude Managed Agents (beta), creating a session without `initial_events` registers it but starts no work. The task arrives as an event, in one of two ways. The developer can send a user event to the existing session, shown here in Python:

```python
client.beta.sessions.events.send(
    session.id,
    events=[
        {
            "type": "user.message",
            "content": [{"type": "text", "text": "Draft a reply to this ticket."}],
        },
    ],
)
```

Alternatively, the first event can go in the create request through `initial_events`, an optional array of up to 50 events. A non-empty list starts the agent loop in the same call, and the session is created directly in the `running` status.